**Keeping the final score independent of round selection**

Under the default two-way split for iterating on a Claude-powered app, the test score both chooses the best round and becomes the headline. A team with roughly 150+ eval cases that wants a final figure with no role in that choice can set test aside until the last step and choose the winner on a separate group scored each round. That third group is the validation slice. It is optional, and for the majority of evals the added tracking is not worth it.